The `/mcp` command in Claude Code is the way to verify that the BioRender connector is available. After connecting BioRender in Claude, signing in to Claude Code with the same Claude account and restarting, the user runs:

```
/mcp
```

The connector should appear in the claude.ai section of the resulting list. If it isn't shown, the user selects Show unused connectors at the end of that section.